An engineering director named Ruth wants to find the developers committing the most code through Claude Code. She currently downloads an alphabetical list and sorts it in a spreadsheet.

The Claude API's List User Activity endpoint (`GET /v1/organizations/analytics/users`, beta, Claude Enterprise plan, `read:analytics` key) can sort on the server with `order_by`:

```http
GET /v1/organizations/analytics/users?date=2026-06-08&order_by=claude_code_metrics.core_metrics.commit_count
```

The default field is `email_address`. Other choices are `last_activity_date`, `web_search_count`, and selected metrics under `chat_metrics` (such as `chat_metrics.message_count`), `claude_code_metrics.core_metrics`, `cowork_metrics`, `design_metrics`, `office_metrics` (excel, outlook, powerpoint, word) and `chat_cowork_unified_metrics`. Only the supported fields work, and any other value returns 400. Sending `order_by=email_address` together with `group_by[]` also returns 400. `last_activity_date` needs `starting_date`, and the unified values need Chat and Cowork unified to be available.